**`hooks` in console JSON can block the organization's connection**

`hooks` in the Enterprise Admin Console's Claude Code JSON has an extra consequence on a computer that doesn't accept the organization's commands. Besides skipping the hooks, Claude Code in the terminal doesn't use the organization's connection at the next start. It then doesn't start unless the developer or the computer sets a provider. Its message gives the same cause as `/status`, namely that Claude Code `runs commands only from the organization whose commands ran here first`.